**classic-scopes.md in the Zoom plugin**

`skills/oauth/references/classic-scopes.md` is a reference file in the Zoom plugin, which lives at `partner-built/zoom-plugin` in Anthropic's `knowledge-work-plugins` GitHub repository. Titled "Classic OAuth Scopes", it cites Zoom's developer documentation at https://developers.zoom.us/docs/integrations/oauth-scopes/ as its origin. Entries name a classic scope (an OAuth permission), give a short description, and list the associated Zoom APIs. Scopes are grouped into categories, among them Zoom User, Zoom Video Management, ZoomCommerce and ZoomVirtualAgent.